Pricing the damage from history edits takes three values per conversation: what reasoning was lost, the eval score, and the token usage. A team whose harness performs client-side compaction on a preserved-thinking model such as Claude Fable 5.1 gets them from one Claude API eval run. The harness stays as it is, and the eval runner sets `drop_block`, under which invalidated `thinking` blocks are dropped. Comparing affected conversations with the others gives the direction and size of any score loss or extra token use. The per-response record that makes this join possible is `input_transformations`.